**Seeing an organization's workspaces and adding a new one**

An organization that wants to know which workspaces it has can ask the Claude API with `GET /v1/organizations/workspaces`; this call is List Workspaces. To make a new workspace, keep the URL and switch the method, sending `POST /v1/organizations/workspaces`. The name of that second call is Create Workspace, and both belong to the Claude API's Organization endpoints.